A sailing-route planner writes its own log summaries in a skipper-friendly format and won't give that up. It keeps the last few turns after each summary and resends them to Claude Fable 5.1, a model whose prefix check compares thinking blocks with the conversation that produced them. Since the summary replaced earlier messages, that thinking would fail.

One remedy on the Claude API is to delete the reasoning from the kept turns. Both block types go, `thinking` and `redacted_thinking`, while every other block stays. In Python, with assistant content stored from earlier responses:

```python
for message in kept_turns:
    if message["role"] == "assistant":
        message["content"] = [
            block for block in message["content"]
            if block.type not in ("thinking", "redacted_thinking")
        ]
```

There is a cost. Claude Fable 5.1 reads those turns without the removed reasoning, and output token usage can rise.